A developer saves conversations from her language-practice app in a database column with a length cap, and she assembles streamed replies with a loop she wrote herself. Follow-up messages to the Claude API now fail with a 400 `invalid_request_error`:

```text
messages.{i}.content.{j}: Invalid `signature` in `thinking` block
```

A thinking block carries Claude's reasoning along with a `signature` field, and this message means that the signature was truncated, altered, or sent empty. Both of her shortcuts are suspects. The column may be clipping the value, and the loop may be ignoring the `signature_delta` event in the stream.

She widens the storage so that the entire signature is saved. For streaming, she replaces her loop with the SDK's helper for building the message, so that `signature_delta` is kept.